The chief investment officer of a family office is weighing a direct stake in a food manufacturer. The family wants to see, side by side, what a good outcome, an expected outcome and a poor outcome would look like.

Step 4 of the returns-analysis skill, part of Anthropic's anthropics/financial-services repository, has Claude build three scenarios named Bull, Base and Bear. They appear as columns in one table, and each is reported on the same six rows:

- Revenue CAGR (compound annual growth rate)
- Exit EBITDA margin
- Exit multiple
- Exit EBITDA
- MOIC (multiple on invested capital)
- IRR (internal rate of return)

Since the rows are identical for all three columns, the family can read across a row to compare a single measure, or down a column to see one case whole. The skill's Excel workbook includes a scenario summary.